**Q: My manager wants "the newest Sonnet", finance wants "the cheapest Sonnet", and I just want something balanced. Are we arguing over three different models?**

All three requests lead to one model on the Claude API: Claude Sonnet 5.6, model ID `claude-sonnet-5-6`. It is the default when someone says "Sonnet" without a version, and it is the pick for a "balanced" model. Requests that describe Sonnet by an attribute, such as "newest sonnet", "latest sonnet" or "cheapest sonnet", resolve to that ID as well. A different Sonnet ID comes into play when a specific version is named; "Sonnet 5.5", for instance, means `claude-sonnet-5-5`.